**Delegating a task to a separate context window**

Claude Code can hand a task to a worker that runs on its own in another context window and reports only its end result. The main conversation never sees the tool calls or outputs produced along the way. This worker is a subagent, and the tool that launches it is `Agent`. Anyone who wants an upper bound on the number of turns it takes puts `maxTurns` in the subagent definition.